A coding assistant shows a meter for how large the conversation has grown. After the team switched to sending only each turn's new messages, the meter began reporting tiny numbers, because it counts the outgoing payload.

That switch was to Message Threads, the Claude Messages API beta (header `message-threads-2026-08-12`) in which the server holds earlier turns. Threads don't support token counting, so adding `thread` to a counting request is no solution. There is also no API to read a thread back.

To get the real size, count the full conversation together with `system` and `tools`, leaving `thread` out. The assistant already needs its own copy of the history, since it must replay everything after a `thread_not_found` 404, and that same copy feeds the count. Include `system` and `tools` even though continue requests omit them: they were sent on the create request that began the thread.